**I expected a `200` from the tunnel test and got `202` in the proxy log. Is that a partial failure?**

No, `202` passes. When you verify a Claude Enterprise MCP tunnel, the `status` on the `request completed` line in the `mcp-proxy` log is your MCP server's response, and it reads like this:

- `200` or `202` at the time of the request: the tunnel works.
- `401` before sign-in: normal.
- Any other status for the call, or no line at all: the request failed somewhere, and you need to find where.

Make sure you're reading the right line. It should have the connector's hostname in `request_host` and match the time of the tool call. Pull the log within 2 minutes of that call.